Different needs map to different features in Claude Managed Agents. Configuring success criteria and attaching evaluation hooks is done with outcome definitions. Invoking a sub-agent, handing off its results, or choosing a pattern for composing agents falls under multi-agent orchestration. A question about how a capability is packaged and then loaded for a managed agent points to skills.